`connection_id` identifies the connection between a customer's Claude organization and one of your user profiles in Linked billing (Claude Platform OAuth, beta). It arrives in the response to the code exchange at `auth.claude.com`. Keep it with the customer's record, because your back end uses it to end the connection later. Don't look in that response for the organization the customer chose to link, since it isn't included.